**Q: Long-time vim user here. Does Claude Code's vim mode let me select text visually, or am I stuck with normal and insert?**

A: Visual selection is there. Claude Code 2.1.118 added two vim modes: visual mode, entered with `v`, and visual-line mode, entered with `V`. Both come with selection, operators, and visual feedback, so you can select text, see what is selected, and apply an operator to the selection. The lowercase key gives you visual mode and the uppercase key gives you the line-based variant. If neither key does anything, check that you are on 2.1.118 or later.